A developer who wants one Node.js backend to receive Zoom webhook events and also take actions through the Zoom REST API can build it with Rivet, using typed module clients. That approach is written up in the partner-built Zoom plugin for Claude, found in the GitHub repository anthropics/knowledge-work-plugins. Among the plugin's use-case guides, the one covering this combination of event handling and API actions is titled "Rivet Event-Driven API Orchestrator".